An hour into a long Claude Code session on a data pipeline, Tomasz presses `Shift+Up` to get more careful reasoning. A question appears: **Change effort level?** He wonders why a keystroke needs confirming and whether saying yes costs anything.

It can. The effort level controls the balance between token spend and capability, and Claude Code's effort shortcuts (`Shift+Up`, `Shift+Down`, `Ctrl+X =` and `Ctrl+X -`) move it one step for the current session. When Claude Code shows that question after one of these shortcuts and the user confirms, the next response from Claude can take longer and cost more. The cause is a prompt cache miss.

Tomasz has a hard bug ahead and wants the higher level, so he confirms, knowing that the reply right after the switch may be slower and pricier.